**If users expand my card, do they lose their place in the chat?**

*Planning an MCP App with a small inline summary that opens into a bigger view on phones. I'm worried people will close it and land somewhere random in a long Claude conversation. Also, will they know it expands?*

They keep their place. On mobile, an inline MCP App card, the form shown directly in the conversation, expands to fullscreen with a smooth transition. Closing fullscreen returns the user to the conversation at the same scroll position.

Signaling that the card expands is your app's job. Provide a clear visual affordance, such as a fullscreen button or tap-to-expand. Your app can ask for the switch by sending `ui/request-display-mode`, and it declares the modes it supports through `appCapabilities.availableDisplayModes` in `ui/initialize`.